**Q: Which OAuth scope do I need to change who owns a Zoom account?**

"Update the account owner" is the Zoom endpoint for this, and it uses `account:update:owner:master` or `account:update:owner:admin`. Those two permission strings come from `granular-scopes.md`, the granular OAuth scopes reference in the oauth skill of the partner-built Zoom plugin in Anthropic's knowledge-work-plugins repository. The endpoint sits in that file's Zoom Account "Accounts" table, where it appears twice: one row lists both the `:master` and `:admin` scopes, and the other lists `account:update:owner:master` by itself.